**Q: The tool my client runs for a Managed Agents session produces an image, not a string. Can the result carry that, and is there a field for failures?**

Yes on both counts. The `user.tool_result` event (beta, valid only on `self_hosted` environments, where the client executes sandbox-routed tools) has an optional `content` array that accepts four block types: text (`BetaManagedAgentsTextBlock`), image (`BetaManagedAgentsImageBlock`), document (`BetaManagedAgentsDocumentBlock`) and search result (`BetaManagedAgentsSearchResultBlock`). For failures there is `is_error`, an optional boolean or null. The event can also include `session_thread_id`, an optional string or null. Unlike those fields, `tool_use_id` is not optional: it identifies the `agent.tool_use` event that the result corresponds to.